**A filter for `denied` that finds nothing**

Code that searches Claude Enterprise's Activity Feed for the word `denied` misses refused connector requests. That value is a request status in the beta Connectors API; the feed words it differently. Denials by an owner or a key are logged with `decision` equal to `dismissed`, a value that setting a block also produces. Approvals by a key are logged as `approved`, and `resolved_count` reports how many waiting members were answered. These fields belong to the activity `admin_connector_request_resolved`.